**I'm tuning how Claude Code handles shell commands. Can I get PowerShell for `!` commands, change how much output Claude sees, and track what files a command touched?**

There's a setting for each:

- `defaultShell` chooses whether Bash or PowerShell runs the shell commands you type with the `!` prefix.
- `bashOutputMaxChars` sets how much of a successful command's output Claude receives inline.
- `bashEditDiffEnabled` records the files that changed while a Bash command ran, in every permission mode.

The first two are allowed in any settings file: user, project, local or managed. `bashEditDiffEnabled` is more restricted and goes only in user settings (`~/.claude/settings.json`) or the managed settings that your organization deploys.